**Where `display_number` and `enable_zoom` do not belong**

Someone moving from a single computer use tool to the entry that declares the whole computer family in Claude's beta Messages API has to leave `enable_zoom` and `display_number` behind. The family entry has no such fields. What it does carry is limited to `type`, `cache_control` and `configs`. That entry is the computer toolset, declared with the type `computer_toolset_20260801`.

```json
{
  "type": "computer_toolset_20260801",
  "configs": null
}
```